The auto permission policy is an automatic option among the permission policies of Claude Managed Agents. Anthropic's changelog announced it on September 10, 2026, in an entry titled "Claude Managed Agents can now run routine tool calls automatically," which was listed for API accounts. With the policy in place, agents can run routine tool calls automatically.